**My endpoint just received `external_key.failed` from Anthropic. I'm new to this. What should the handler do first?**

Acknowledge the delivery by returning a `2xx` status. After that, validate the key through the Admin API:

```
POST /v1/organizations/external_keys/{external_key_id}/validate
```

Fill in `{external_key_id}` with the event's `data.id`, the `ekey_` value that identifies your customer-managed encryption key. Authenticate with an Admin API key or an access token that has the `org:admin` scope.

The same two steps apply to `external_key.recovered`, the other encryption key event in Claude API organization webhooks (beta), so one code path can serve both. The `status` in the validation response, `failure` or `success`, decides what you do next.